### Truncated preview: is the rest of the output gone?

**Asked:** A broad `grep` in my Claude Managed Agents session matched an enormous amount of text, and the model only got a shortened result with a path attached. Did the remainder get thrown away?

**Answered:** Nothing was lost. In Claude Managed Agents (beta), a tool output that exceeds 100,000 characters, about 25,000 tokens, is written to a file in the sandbox automatically. What the model receives in its place is a truncated preview together with that file's path. The path you noticed points to the complete output, and the model can read the full content from there. The threshold concerns tool output in general, so a lengthy `bash` result is handled the same way as your `grep`.